# How to change Claude's instructions partway through a Claude Code session

Edits made during a session reach Claude at different times, depending on the file or setting. These steps show when each change applies and whether it disturbs the prompt cache, the API's stored copy of the unchanged beginning (the prefix) of your requests.

1. **Project-root or user-level CLAUDE.md.** Edit the file whenever you like; the cached prefix survives. Claude Code read these files when the session started and keeps them in memory, so saving an edit does not reload them. To load the new text, run `/clear` or `/compact`, or restart Claude Code.

2. **A nested CLAUDE.md in a subdirectory, or a rule with `paths:` frontmatter.** These load later, on demand, so timing matters. An edit you make before the file loads takes effect. Once it has loaded, its content belongs to the conversation history, and editing the file does not retroactively change that content.

3. **Output style.** Run `/output-style`, open `/config`, or change the `outputStyle` setting. No restart is needed, because Claude adopts the new style with your next message. The style's instructions travel as a conversation message, which lets that request continue reading the system prompt and prior conversation from the cache.

4. **Source files Claude has already read.** Modify them freely. The copy already in the conversation is unchanged by your edit, so the cached prefix stays intact.

If you choose `/compact` in step 1, plan for its cost. Compaction replaces the message history with a summary and rebuilds the cache for the conversation and the project context, so run it at a natural break such as between tasks.